A freelance designer who updates banner sets for several clients is weighing whether building her own add-on for a design tool would repay the effort. She needs two numbers: time to build and time saved.

Anthropic's January 2026 article gives both for one case. Austin Lau, a growth marketer at Anthropic, built a Figma plugin for ad variations with Claude Code, and the project took about 45 minutes to an hour. According to the article, the plugin saved him nearly 30 minutes every time he updated a large batch of creatives across multiple aspect ratios. The saving is tied to that condition, a large batch in several aspect ratios, because such updates had meant endless copying, pasting and switching between Figma and Google Docs. The figures are those reported for Lau's own work.